**Telling whether the model or Claude's code called a tool**

An agent built on the Claude API with programmatic tool calling (PTC) can receive tool calls from two origins: the model directly, or code that Claude runs in the code execution environment. A Claude Cookbook example of November 24, 2025, written in Python for `claude-sonnet-4-6`, logged the origin of every call, and it labeled all eight `get_expenses` requests as coming from code execution. The distinction rests on one field of the `tool_use` block:

```python
caller_type = block.caller["type"]
```

A call made by the model has the value `direct`, while the eight programmatic calls had `code_execution_20250825`.